Before wiring anything into application code, the backend developer of a board-game rules assistant wants to start one agent session from a terminal with cURL. His workload already has an identity token, and he needs a credential that the Claude API will accept.

Workload Identity Federation fits: it trades a workload's identity token for an access token. For a cURL request that creates a Claude Managed Agents (beta) session, he does the following:

1. Set up Workload Identity Federation with the default `workspace:developer` scope.
2. Exchange the workload's identity token for an access token.
3. Put that token in `ANTHROPIC_AUTH_TOKEN`, where the cURL request reads it.

The variable should be set only in the shell that runs the cURL request. `ANTHROPIC_AUTH_TOKEN` takes precedence over the federation settings, so exporting it more widely would override them.